**List Session Thread Events (Claude API, beta sessions API)**

List Session Thread Events belongs to the Claude API's beta sessions API and lists the events of one thread in a session. The endpoint is a GET on the thread's path followed by `/events`:

```http
GET /v1/sessions/{session_id}/threads/{thread_id}/events
```

Here `{session_id}` is the session's ID and `{thread_id}` is the thread's ID. A sibling endpoint, Stream Session Thread Events, shares the same method and prefix but ends in `/stream`.